`name`, `issuer_url` and `audiences` are the three fields that no `auth.issuers` entry may omit on a self-hosted Claude Managed Agents server, where each entry describes an OpenID Connect issuer for single sign-on. None of the three has a default. The first, `name`, does two jobs: log lines use it as the issuer's label, and the server stores it as part of the creator of each resource.